Nothing has been changed yet in a gardening-advice app that runs on Claude. Its developer measured the current version once and simply wants to browse the results: which plant questions passed, which failed, and what the app said. He assumes a report is pointless until a second version exists to compare, so he starts sketching his own results page.

The report from the claude-api skill's `/claude-api build-eval` workflow already handles this case. When `.claude/hillclimb/<flow>/` contains only a single baseline variant (a variant is one evaluated version of the app), `report.html` renders as a pure eval viewer. It shows a per-case table with click-through transcripts.

The form of those transcripts depends on the builder. A report made with the lite builder, `build-report-lite.mjs`, provides links to the trace files, which are the conversations the runner saved.